**How do I assert that some text appears in my mod's pane?**

*In a Claude Code mod test, does `ui.find` throw when an element is missing? Also, my counter's number changes, so an exact string is awkward.*

It doesn't throw for a miss. `find`, a method on the handle that `$.ui.mount` returns, gives you the first matching element as `{ type, props, children }`, and `undefined` when there is no match. That makes `toBeDefined` a natural assertion.

You can search by key, or by element type and text. For the changing number, pass a regular expression, since `text` accepts either a string or a regex:

```typescript
await ui.find({ key: 'more' })
await ui.find({ type: 'Text', text: 'Count: 2' })
expect(await ui.find({ type: 'Text', text: /^Count: \d+$/ })).toBeDefined()
```